An admin who works in the Claude Console clears a customer-owned bucket one workspace at a time in the Enterprise Frontier Safeguards (EFS) beta. Switching to another bucket under **Sealed Safety Data storage** calls for a conversation with the Anthropic account team beforehand. The alternatives are two cards, **Anthropic managed** and, where it's listed, **Legacy ZDR** (Legacy Zero Data Retention). A second setting, **Safety Case and Transcript storage**, may still name the bucket and then needs changing before the save. All of these controls are on the workspace's **Data retention** page.